A small studio that generates dialogue for a fantasy game wants to move to Claude Opus 5.6 on Amazon Bedrock. The developer expects to change the model string to `global.anthropic.claude-opus-5-6` and ship.

One check comes first. Claude Opus 5.6 is a Covered Model, and before calling a Covered Model on Bedrock you must meet its data retention requirement. Covered Models require 30-day data retention unless you qualify to use them with zero data retention.

If retention is turned off and the studio's AWS account isn't confirmed for zero data retention, Bedrock rejects requests to Claude Opus 5.6. To turn on 30-day retention, the developer opens the model's card from AWS's Anthropic model cards and follows its instructions. If the account already has retention on, prompts and responses for Claude Opus 5.6 are retained too.